**Q: How do I hook up another account, say Google Ads, in the Windsor.ai plugin for Claude?**

Ask Claude for the sign-in link. That is the method the Windsor.ai plugin listing in the Claude marketplace gives for adding a data source, meaning a platform such as Google Ads, Shopify or HubSpot whose data the plugin can query. The number of sources allowed depends on the plan. Windsor.ai's free-forever plan covers 1 data source, and the listing says more sources need a paid plan, from $19/month (billed annually) for 3.